**Q: I'm building a little dashboard of which projects our team actually uses in Claude, and a colleague mentioned there's more than one analytics endpoint for projects. What are they?**

Your colleague is right: the Claude platform's beta organization Analytics API has two project endpoints.

```
GET /v1/organizations/analytics/apps/chat/projects
GET /v1/organizations/analytics/projects
```

The first is named Get Chat Project Usage, and the second is named Get Project Usage. Their descriptions are identical: each returns per-project activity for a given day, and each uses cursor-based pagination. The visible difference in the paths is the `apps/chat` segment, which only the chat project endpoint contains. Both endpoints report on a single day, whereas the summaries endpoint covers a date range.